A platform engineer's cleanup job removes an old skill through the public API, taking its twelve versions along in the same request. His inventory script then waits for twelve separate removal events to close out its rows, and they never come.

That request is the public API's cascading skill delete, and the Compliance API activity feed logs it as one consolidated record rather than one version-deleted activity per version. The record is the `claude_skill_deleted` activity:

```
GET /v1/compliance/activities?activity_types[]=claude_skill_deleted
```

Its `versions_deleted` field, an optional, nullable number, is set when the deletion removed the skill's versions in the same request. He can reconcile it against the earlier version-created records: the count should be 12, and `deleted_version_ids` lists the removed IDs, up to the newest 1000. A skill that works as a plugin is logged as `claude_plugin_deleted` instead.